**Q: Old drafts and outdated files in my Claude project: leave them or delete them?**

Remove the ones you're no longer actively using, and make that cleanup a regular habit. The context window, which is how much content Claude can process and remember at once in a chat, has a fixed size for your plan that you can't increase. Clearing unused files out of a project is one of the ways to maximize the context space available. It also helps optimize your usage limits, the caps on how much you can use Claude over a given period. Keeping project instructions short serves the same two goals.